Analytics > Surveys, the in-product survey tool for Claude Team and Enterprise organizations, reports results in three forms. It shows response rates, it breaks answers down by surface and by group, and it offers a CSV export for each survey. The surveys themselves are short questions about what users get out of Claude, shown to them as a small card in Cowork or chat.